**My cleanup job drops any saved channel ID that 404s on the Claude Tag API. A teammate says that's risky. Why?**

Your teammate is right, for two reasons. First, a `404` on a stored channel or workspace ID can mean the resource was removed, but it can also mean the resource got another ID. Look up the current one: find a workspace in your list of workspaces, or find a channel by Slack's own IDs.

Second, the `404` might not be about that ID at all. Have the job list your workspaces before discarding anything. If that listing fails too, the saved ID might still be valid, so keep it and fix the listing error first. The Claude Tag API is a beta for Claude Enterprise organizations.